A dropped handoff, according to Anthropic's single-agent-loop-kit skill, is the usual way a change to how agents pass work to each other goes wrong: the second agent never gets what the first one found. The eval catches it only on a chain (a set of agents that run together) for which it has a task. Before any change, the skill therefore checks that the eval has a task for every chain production uses.